# Credentials and the web API: `/ship` and `/steward` on GitLab, Bitbucket, and Azure DevOps

Claude Code has two commands for getting a pull request ready. `/ship` opens the pull request if the branch has none, reviews the change, and starts a watch, the ongoing work in which Claude handles failing checks, conflicts, and comments. `/steward` skips the review on a pull request that is already open. GitLab, Bitbucket, and Azure DevOps need Claude Code v2.1.348 or later.

On those three hosts, Claude Code does its reading and writing through the host's web API. The sign-in it can send is the token or password that git keeps for the repository's HTTPS address, or your `glab` token. Cloning over SSH does not keep that credential out of use, and a limited watch is the only exception.

The credential travels to gitlab.com, api.bitbucket.org, dev.azure.com, or a server that you host yourself. Claude Code asks before sending it only when the server is self-hosted, so expect no question for the three public addresses.

Where the credential rests depends on where it came from:

| Credential | Where it is kept |
| :- | :- |
| Git's sign-in | Your git credential helper. The `store` helper leaves it unencrypted on disk |
| A token pasted into a sign-in dialog | The macOS Keychain, or with your Claude login |

One setting stops the API traffic. Add the host's name, without a port, to `sandbox.network.deniedDomains`. This has a side effect and a limit. `/ship` also stops making its commit and push, and git commands that Claude Code runs itself continue to contact the host.